**We run services on several different JDKs. Will Claude SDK calls need to be written differently for each one?**

They won't. The `anthropic-java` library, Anthropic's Java SDK for the Claude API, has a minimum of Java 8 and supports every release from there up. The calls you make against it are the same on all supported JDKs, so a line such as `client.messages().create(params)` reads identically in your oldest and newest services.

What can differ is the code around those calls. Anthropic's examples use JDK 25 conveniences like `IO.println()` and a bare `void main()`, which older compilers need rewritten, but that is example style and not an SDK requirement. The Java 8 minimum describes the core library; the `anthropic-java-mcp` add-on states its own required version.